Marisol, a billing coordinator at a physical therapy practice, starred a Cowork task in Claude Desktop because she wanted to keep it, then didn't touch it for two months. When she looked again, it was gone.

Her organization has the HIPAA configuration, a Claude Enterprise setting, applied. Under it, Claude Desktop deletes Cowork (local mode) tasks, which are stored on her own computer, once they have been inactive for longer than `cleanupPeriodDays`, 30 days by default. Starring a task doesn't protect it, and archiving doesn't either. Running or opening a task counts as activity, so a task Marisol opens within the period isn't deleted for inactivity.

One kind of folder is exempt: task folders for background sessions that Dispatch created stay on the computer until an administrator deletes them. Her IT administrator needs to clear those separately.